**Will setting `skills` or `hooks` hide the defaults?**

*I've been bitten by `commands` overriding its folder in a Claude Code plugin. Before I touch `skills`, `hooks` or `mcpServers`, do they override as well?*

None of those do. `skills` is additive: Claude Code keeps scanning `skills/`, and the directories you list in `plugin.json` load alongside it.

`hooks`, `mcpServers` and `lspServers` merge. The default file loads first, and the manifest's declarations are merged into it. Those defaults are `hooks/hooks.json`, `.mcp.json` and `.lsp.json`, the last two at the plugin root. Watch the names for the two server keys, since an MCP or LSP server name declared later replaces an earlier one.